# Design note: handling fast mode in scripted Claude Code runs and Agent SDK applications

**Context.** Our automation calls Claude Code in non-interactive mode with fast mode, the faster and more expensive configuration for supported models, passed in `--settings`:

```bash
claude -p "Summarize this project" --model claude-opus-5-5 \
  --settings '{"fastMode": true}' --output-format stream-json
```

**Decision 1: exhausted credits are not a failure.** When usage credits run out partway through a session, Claude Code takes each fast mode request that was rejected and retries it at standard speed and standard pricing. The run keeps going, and there is no cooldown to wait for.

**Decision 2: watch the stream and deduplicate.** With `--output-format stream-json`, and equally through the Agent SDK, the condition arrives as a message of type `system` with subtype `notification`, carrying the text "Fast mode disabled · Out of usage credits". It repeats once per turn while credits remain exhausted, so our alerting should collapse the repeats. Despite the wording, fast mode stays on in these sessions, so nothing needs to be re-enabled.

**Decision 3: don't depend on `/fast on` under a managed opt-in policy.** The setting below, valid in any settings file, makes all sessions start with fast mode off until a user runs `/fast`:

```json
{
  "fastModePerSessionOptIn": true
}
```

If managed settings supply that key, `/fast on` is accepted only in an interactive terminal session. Non-interactive mode gets a refusal saying that the organization has disabled fast mode, as do the VS Code extension, cloud sessions and any other surface.